`/claude-api cost-optimize` is a workflow for cutting Claude API spend per completed task, and it opens with Step 0. That step establishes three things before any cost lever is sized: the scope (which code is audited), the quality bar (the check that shows whether output got worse), and the baseline cost per task. All three are stated at the top of the report. The baseline value may read "pending Step 1" at first, since Step 1 supplies the usage reports and token estimates it can depend on.